Suppose you inherit a secret for the Claude Compliance API and nobody recorded its permissions. Read its prefix to learn the key type. If it is a Compliance Access Key, open the claude.ai API settings page (`claude.ai/admin-settings/api-access`), go to **Keys**, and read the **Scopes** column. A Console Admin API key offers no scopes to select on the Claude Console's Admin keys page. The third source of information is any call that exceeds the key's permissions: its 403 response names them in the `Missing required scopes` message.